Costs for a restaurant menu translator rose by exactly a tenth after a teammate changed one request setting so that processing stays in the United States. The developer expected only input to be affected, yet every line of the usage breakdown moved.

The setting is the Claude API's data residency parameter:

```
inference_geo: "us"
```

For Claude 4.6 and later models, US-only inference applies a 1.1x multiplier to all token categories: input, output, cache writes and cache reads. On Claude Opus 4.7, $5 input and $25 output per million tokens become $5.50 and $27.50. On Claude Haiku 5.5, the multiplier also covers the higher prices charged for prompts over 100,000 tokens.

Global routing, `inference_geo: "global"`, is the default and uses standard pricing, so returning to it removes the increase. Models earlier than Claude 4.6 don't support the parameter.